Seven areas organize the company policy questions that employees commonly raise with Anthropic's human-resources plugin. Time away is under PTO and Leave, and the remaining six areas are Benefits, Compensation, Remote Work, Travel, Conduct and Growth. This grouping appears under the heading "Common Policy Topics" in the plugin's policy-lookup skill, which finds and explains company policies in plain language.